**Does blocking a connector turn it off if we already enabled it?**

*I thought setting a block would act like a kill switch. I blocked a connector that our Claude Enterprise organization has enabled, and the block doesn't seem to be doing anything.*

A Connector Request Block stops members from asking for a directory connector, and when the organization has that connector enabled, the block waits. It takes effect once the connector is removed. So calling Set Connector Request Block (`POST /v1/organizations/connector_request_blocks/{directory_connector_id}`) on an enabled connector puts a block in place that applies after removal. To have it apply, remove the connector from the organization. The endpoint is in the Claude API's Connectors API, a beta that is available to Claude Enterprise organizations only.